A community radio network wants listener questions answered by text in Yoruba and Swahili. The developer expects the two African languages to behave alike on Claude and plans one shared test pass.

Anthropic's zero-shot table for Global-MMLU, a 42-language version of the MMLU test set, suggests testing them separately. Yoruba has the lowest score relative to English for all four listed models:

| Language | Claude Fable 5.2 | Claude Opus 5.6 | Claude Sonnet 5.6 | Claude Haiku 5.5 |
| --- | --- | --- | --- | --- |
| Swahili | 99.2% | 98.4% | 97.7% | 94.0% |
| Yoruba | 98.5% | 97.2% | 95.0% | 87.0% |

Each number is a percentage of that model's own English score, measured with adaptive thinking at `max` effort, so it compares languages within a model and doesn't rank models. The 0.7-point gap on Claude Fable 5.2 is within measurement noise (under about 1 point). The 7-point gap on Claude Haiku 5.5 is not.